**Leaving disableAutoUpdates unset in an MDM deployment of Claude Desktop**

With `disableAutoUpdates` left unset, Claude Desktop for Windows manages its own versions alongside an MDM (device management tool). A Team or Enterprise administrator deploys the MSIX once through a Win32-wrapped `Add-AppxProvisionedPackage` install. A custom detection script then checks the output of this command for a version greater than or equal to the provisioned one:

```powershell
Get-AppxPackage -Name Claude
```

That comparison keeps the MDM reporting Installed after the app self-updates.